Imagine a Java method that names a model, assembles a text block and marks that block as cached before calling `client.messages()` on the Claude API. The Java SDK types for those steps are `Model`, `TextBlockParam` and `CacheControlEphemeral`, with `ContentBlockParam` for content blocks. None is a beta type, so they share the non-beta package with the `StructuredMessage*` classes: `com.anthropic.models.messages`.

```java
// Model, TextBlockParam, ContentBlockParam,
// CacheControlEphemeral, StructuredMessage*
import com.anthropic.models.messages.*;
```